Food trucks move often, and a lunch finder app has Claude read each vendor's "where we are today" page. A user writes, "That was this morning's spot, check again right now." The developer's first idea is to add a random string to the URL so that the page looks new.

The Claude API's web fetch tool, which retrieves page content server-side, has a fetch cache and a setting for skipping it. From `web_fetch_20260309` onward, including `web_fetch_20260318`, the tool accepts `use_cache: false` to bypass the cache.

The setting is meant for two cases only: the user asks for fresh content, or the page changes quickly. The location page qualifies on both counts. A request that reads a vendor's history page, which seldom changes, should leave the setting out unless the user asks for a fresh copy.